# What Claude Can Read Through the PubMed Connector

The PubMed connector, also called the PubMed integration, is a remote connector that links Claude directly to the PubMed database. The U.S. National Library of Medicine maintains that database, which holds over 36 million citations for biomedical literature. With the connector in place, Claude reads abstracts and full papers to clarify experimental approaches, pick out key findings, judge whether work is novel or applicable, and surface particular papers for closer study.

Claude's access can be pictured in three layers.

**Search and metadata.** Claude finds articles by keyword, author, journal or advanced query syntax. For a given article it can retrieve the abstract, the authors, the publication date, citations and a link to the full article.

**Full text.** This layer is narrower. The complete text of a paper is retrievable only when the paper is in PubMed Central (PMC), a free full-text archive of biomedical literature. PMC contains approximately 8 million full-text articles, far fewer than PubMed's citation count. For a paper outside PMC, Claude can give the title, authors and abstract if they are available, along with a link so that you can review the article yourself. A request such as "Compare the methods of these two papers" is the kind of task that full-text access supports.

**Related records.** PubMed and PMC are the databases that the connector primarily accesses, but it also finds related articles across NCBI databases. When you ask for connections, Claude can discover related data in databases such as NCBI's Gene, Protein and Nucleotide databases. "Find genes associated with this article" and "Are there any nucleotide sequences linked to this study?" are typical prompts.